**Q: TypeScript Agent SDK, `/usage` result. `rate_limits` is null. Why?**

A: Claude Code couldn't get the plan's usage. One cause is a session whose OAuth token lacks the `user:profile` scope. In `SDKUsageReport`, the structured `/usage` report carried as `usage_report`, `rate_limits` is nullable for that case. When it is present, it holds the plan's usage rows in `limits` and the usage-credits spend in `extra_usage`. Check for `null` before reading either one:

```typescript
import type { SDKUsageReport } from "@anthropic-ai/claude-agent-sdk";

function show(report: SDKUsageReport) {
  if (report.rate_limits === null) {
    console.log("Plan usage unavailable");
    return;
  }
  console.log(report.rate_limits.limits, report.rate_limits.extra_usage);
}
```

The type is experimental and is exported by Agent SDK v0.3.273 and later.